The gem name `anthropic`, under which the Anthropic SDK for Ruby is published on RubyGems, was donated by @alexrudall (github.com/alexrudall). The project thanks @alexrudall for donating the name, for giving feedback, and for paving the way by building the first Anthropic Ruby SDK. The gem provides access to the Claude API from Ruby applications.